HIPAA readiness is one of two data handling categories in which Claude's computer use tool, the screenshot, mouse, and keyboard tool for desktops, has eligible status. The other category is zero data retention, where restrictions apply to Covered Models. Both statuses have a stated scope, which is the Messages API endpoint `/v1/messages` used with the `computer` toolset or tool.